To produce a full branching script for a narrative video game, a writer-programmer asks Claude Opus 4.7 for one act at a time and glues the pieces together. Character details drift at the seams. Nothing about the job needs a synchronous answer.

The ceiling behind the chunking is the synchronous Messages API limit of 128K output tokens. The Message Batches API raises it: Claude Opus 4.7 supports up to 300K output tokens there when the request carries this beta header:

```
output-300k-2026-03-24
```

The higher limit is in beta and applies to batch requests, while synchronous calls stay at 128K. The header also works with Claude Opus 5.5, Claude Opus 5, Claude Sonnet 5.5, Claude Sonnet 5, Claude Haiku 5.5, Claude Opus 4.8, Claude Opus 4.6 and Claude Sonnet 4.6. Batch API requests are also 50% off.